**I set `"timeFormat": "%H:%M"` in Claude Code and the transcript viewer shows no date. How do I get one?**

Add date directives to the pattern. When `timeFormat` holds a strftime pattern, the Claude Code transcript viewer uses that pattern as the entire timestamp, and `%H:%M` contains only hours and minutes. To place the date ahead of the clock, change your settings file to this:

```json
{
  "timeFormat": "%Y-%m-%d %H:%M"
}
```

You will then see values such as `2026-09-01 18:05`. The pattern applies to the turn duration message as well, so the date shows up there too and not only in the transcript viewer. The `timeFormat` key needs Claude Code v2.1.257 or later, and patterns can't be entered through `/config`.